**When a checker complains in the Anthropic Python SDK**

The first response to a lint or type error in the anthropic-sdk-python repository is to correct the code or its types, because the repository's CLAUDE.md holds that a suppression there usually hides code that is doing something wrong. Only when the checker itself is mistaken should a contributor silence it, following the Typing rules in the same file. The suppression comments covered by this guidance are `# noqa`, `# pyright: ignore` and `# type: ignore`.